**First time setting up OpenTelemetry export on the Claude Platform. An older tutorial has me adding a header with "telemetry-destinations" in it. Is that step necessary?**

You can skip it. The tutorial means the `telemetry-destinations-2026-08-11` beta header, which belonged to the period when OpenTelemetry export was in beta. OpenTelemetry export came out of beta on December 16, 2026, and from that date the telemetry destinations API no longer required the header. A new integration can call the API without it. If you also maintain code that was written during the beta, Anthropic's "Migrate from the beta" guide for OpenTelemetry export is the place to look.